# Design note: a table that compares an agent's versions

**Goal.** Build an internal view with one row per version of a Managed Agents agent, so that changes in model, skills and tools are visible side by side.

**Data source.** The Claude API's beta endpoint `GET /v1/agents/{agent_id}/versions` (List Agent Versions) lists the versions of one agent, so the view loads one agent at a time. We set `limit` to its maximum of 100 instead of relying on the default of 20 results per page.

**Columns.** The shapes below follow Anthropic's example response.

| Column | Read from | Example value |
|---|---|---|
| Model | `model.id` | `"claude-opus-5-5"` |
| Effort | `model.effort.type` | `"low"` |
| Speed | `model.speed` | `"standard"` |
| Inference geo | `model.inference_geo` | a string |
| Execution identity | `execution_identity.type` | `"service_account"` |

**Skills cell.** Every entry in `skills` has a `skill_id`, a `type` and a `version`. We group them by `type`: `"anthropic"` for an entry such as `xlsx`, and `"custom"` for an entry such as `skill_011CZkZFNu9hAbo3jZPRgTmx`. The parser must treat a skill's `version` as a string (`"1"`, `"2"`), unlike the agent's own `version`, which is an integer.

**Tools cell.** The example's `tools` array contains a toolset of type `agent_toolset_20260401`. We display its `configs` list and two values from `default_config`: `enabled`, which is `true` in the example, and `permission_policy`, which is `{"type": "always_ask"}`.

**MCP cell.** For each entry in `mcp_servers` we show `name` and `url`. The example entry is `example-mcp`, with `"type": "url"`.